**Q: I can find MCP's Lead and Core Maintainers easily enough, but where do I see everyone else who maintains a piece of the project, plus the Working Groups?**

The current Maintainers and Working Groups of the Model Context Protocol (MCP) are listed in the `MAINTAINERS.md` file of the `modelcontextprotocol/modelcontextprotocol` repository on GitHub:

https://github.com/modelcontextprotocol/modelcontextprotocol/blob/main/MAINTAINERS.md

In MCP's structure, Maintainers are the people who drive components within the project, such as SDKs, documentation and Working Groups. Working Groups are the groups that develop concrete solutions by producing deliverables like implementations or Specification Enhancement Proposals (SEPs), the format for proposing changes to the MCP specification.